**Teams keep workflows on (Claude Managed Agents, beta)**

A team, in a Claude Managed Agents multiagent setup, is a set of helper or specialist agents that was deliberately asked for. Its coordinator uses `"workflows": {"type": "enabled"}` in the `multiagent` block, and that holds even when the team processes a single item at a time. The disabled setting has a narrow purpose: one agent that answers questions individually and passes a question's reading to copies of itself. It does not extend to teams.